A freelance translator keeps several client jobs open in the Claude desktop app. She would like each job to have its own look behind the chat, and she wants to know which looks she can choose from.

The Theme Examples plugin from the Claude marketplace covers both wishes. It supplies thirty-eight animated backdrops that sit behind the chat, and they are set one per project or one per session. She can give each client project its own backdrop, or have a backdrop belong to a single session instead. To learn what the backdrops are called, she runs this command:

```
/custom-theme list
```

The command names the backdrops that the plugin provides.